# Who does what when an agent calls a tool

Handling a tool call in Claude Managed Agents (beta, header `managed-agents-2026-04-01`) is shared work between the server that hosts the session and the client that you write.

**The session announces.** Whether the pause comes from a custom tool, which runs in your system, or from a permission policy that demands confirmation, the call is emitted as an event: `agent.custom_tool_use`, `agent.tool_use`, or `agent.mcp_tool_use`. The client reads `evaluated_permission` on that event (spelled `evaluatedPermission` in Java and PHP, `EvaluatedPermission` in C# and Go) to learn what answer is due. The session continues once all blocking calls are resolved.

**The server relays.** In a multiagent session, the caller may be a subagent. The server cross-posts the subagent's blocking events to the primary thread, so they show up there as well.

**The client decides and executes.** A value of `ask` calls for a `user.tool_confirmation` with `tool_use_id` set to the event ID and `result` set to `"allow"` or `"deny"`. Approval alone does not finish a custom call. The client then runs the tool and follows with a `user.custom_tool_result`.

**The server closes denials.** After a custom call is denied, the client neither runs the tool nor reports a result, because the server answers that call.

**The client prevents double execution.** With async tools, where the agent can keep working while a call waits, one call can be listed in several `session.status_idle` events. The server accepts a second result for the same call and gives it no effect. The tool itself ran in your system, however, so a custom tool that sends an email would have sent two. Running each call only once is the client's job.